**Still paying the crew when staging is blocked**

An owner should come away with a payroll they can run even if the payroll system is down. For that reason the fallback is a run sheet to enter by hand, not an aborted session. If staging or the books sync is impossible, for example because of blockers or a lack of write access, the final recap says so, and a journal-entry summary accompanies the run sheet so a bookkeeper can key it in. The payroll-prep skill's blocker check picks the path. This behavior is specified in plan-payroll, a skill of Anthropic's Small Business plugin.